**Q: The SDK thread helper still has a response whose output failed my schema. That means the server has it too, right?**

Not necessarily. On a message thread (Messages API beta, header `message-threads-2026-08-12`, where the server keeps the conversation between requests), output that never matches its schema shows up as `stop_reason: "schema_enforcement_failed"`, or as an `error` event when you stream. The API might not store that response, while the SDK helper can keep it, so the two copies may disagree.

If you run your own loop with a schema or strict tools, act as soon as you see either signal. Don't send a continue request and wait for a 404 `thread_not_found` to tell you. Keep the failed response out of your history, then send a new create request (`"thread": {"type": "create"}`) without it.